**The optimization loop for an Agent Skill's description**

The optimization loop improves the `description` that agents use to decide whether to load an Agent Skill. It works on eval queries split into a train set and a validation set:

1. Evaluate the current description on both sets.
2. Identify failures in the train set.
3. Revise the description.
4. Repeat until all train set queries pass or meaningful improvement stops.

Changes are guided by train set failures alone. Validation results stay out of the revision process, whether a person or an LLM writes the revision.